**How to add one tool to an existing Claude Managed Agents session**

In Claude Managed Agents, a session's tool list can be edited after creation with `sessions.update()` (`client.beta.sessions.update` in the Python SDK). The arrays you send for `agent.tools` and `agent.mcp_servers` replace the current ones completely, with no merging, so adding a single tool is a read, modify and write sequence.

1. **Bring the session to `idle`.** The update requires that status. If the session is `running`, interrupt it first. Take care when async tools are in use: there `running` may only mean that the agent is waiting for a call, and interrupting ends that work.
2. **`GET` the session.** This gives you the arrays currently in force.
3. **Append the new entry and leave the others intact.** The toolset entry must retain its `default_config` and `configs`, and every custom tool must retain its `permission_policy`. Dropping them sends the policy back to `always_allow` and switches the web tools on again.
4. **`POST` the complete arrays back.**

A finished Python update that includes the Linear MCP server has this shape:

```python
client.beta.sessions.update(
    session.id,
    agent={
        "tools": [
            {
                "type": "agent_toolset_20260401",
                "default_config": {"permission_policy": {"type": "auto"}},
                "configs": [
                    {"name": "web_fetch", "enabled": False},
                    {"name": "web_search", "enabled": False},
                ],
            },
            {"type": "mcp_toolset", "mcp_server_name": "linear"},
        ],
        "mcp_servers": [{"type": "url", "name": "linear", "url": "https://mcp.linear.app/sse"}],
    },
)
```

The `mcp_toolset` entry names `linear`, and the `mcp_servers` array defines a URL server under that same name. If the session has other tools or servers that should survive, they belong in these arrays too.